**Do I have to work through Anthropic's "Build a tool-using agent" tutorial in order, carrying my code forward from step to step?**

You don't need to carry any code forward. The tutorial, which teaches tool use on the Claude API, is organized as five "rings," and every ring is a complete program. Copy one into a fresh file and it runs without anything from earlier rings.

Reading in order still helps, because each ring adds exactly one concept to the one before it. All five build the same calendar-management agent. Ring 1 is a single hardcoded tool call: one tool, one user message, one result. Rings 2 through 4 write the agentic loop by hand, with Ring 4 covering error handling. Ring 5 replaces that loop with the SDK tool runner, which runs it for you.